**What's missing and what's built in when you copy the Python refresh sample**

Copying Anthropic's Python sample for refreshing Linked billing customer tokens doesn't give you a running service; Claude Platform OAuth is also still in beta. Reading and writing the secret store is your code, and until it exists `load_tokens()` and `save_tokens()` raise `NotImplementedError`. Coordination across replicas is yours too, since the `threading.Lock` held for each connection ID works inside a single process. One protection is already there: printing a `ConnectionTokens` object shows neither the refresh token nor the access token, thanks to `field(repr=False)`.

```python
@dataclass
class ConnectionTokens:
    refresh_token: str = field(repr=False)
    access_token: str = field(repr=False)
```